**Cache diagnostics outside beta in C#**

Cache diagnostics for the Claude API reached general availability in the Anthropic C# SDK on 2026-09-28, with release 12.51.0. A developer looking for the feature finds it on the message types, under one name on the request side and the response side alike. That name is `diagnostics`, and the types that carry it are `Message` and `MessageCreateParams`.